Kwame's test requests are ready, but he words the hand-off to the agent differently each time and the resulting files land in unpredictable places. An Agent Skills eval run, one execution of a test case, needs four things: the skill path, the test prompt, any input files and the output directory. Instructions for a run that uses the skill look like this:

```
Execute this task:
- Skill path: /path/to/csv-analyzer
- Task: I have a CSV of monthly sales data in data/sales_2025.csv.
  Can you find the top 3 months by revenue and make a bar chart?
- Input files: evals/files/sales_2025.csv
- Save outputs to: csv-analyzer-workspace/iteration-1/eval-top-months-chart/with_skill/outputs/
```

The baseline run, which supplies the point of comparison, uses the same prompt without the skill path and saves to `without_skill/outputs/`. Kwame can reuse the block above for it by removing the skill path line and changing the save location.